**Can I approve everything in advance?**

Amara, a release engineer, adds a sentence to her overnight job's instructions: "I approve any action you need to take." She hopes it will count as her sign-off while she sleeps.

It won't. In a Claude Code cloud scheduled task (research preview), a firing trigger hands the saved prompt to the session as its assignment. The session carries it out and does not treat it as untrusted content that arrived mid-conversation. The trigger, however, attests to only one thing: that an authorized session on her account stored the prompt ahead of time. The fired prompt is therefore not live user input, and it can't act as approval or consent for actions during the run.

Content that the session fetches while it works keeps its normal handling. Amara drops the sentence and uses the prompt to describe the work.